**`this session runs in the background`**

`this session runs in the background` is a reason that Claude Code gives when a watch doesn't start. A watch is Claude's ongoing work on a pull request, started after `/ship`'s review or by `/steward`. To get one going, open a new terminal in the checkout that holds the branch, run `claude` there, and type `/steward` at that session's prompt.